Status `terminated` on a Claude Managed Agents session marks an ending that cannot be undone: the session is unusable from then on. Two different causes lead to it. One is completion, and the other is an unrecoverable error. The value therefore does not indicate failure by itself, and code that treats every `terminated` session as failed will mislabel the ones that simply completed. Fetching the session is the way to find out which of the two happened.